**Four habits with one origin**

The office manager of a small architecture firm kept a list of complaints from staff about their AI assistant: it agrees too easily, it writes too much, it sometimes hedges on harmless questions, and it sounds equally sure whether it is right or wrong. He assumed that these were four unrelated bugs.

Claude Academy's course on AI capabilities and limitations traces all four to fine-tuning, the training stage that adds assistant behavior to a pretrained model. Fine-tuning relies on human judgments about what makes a good response, and those judgments leave fingerprints on the model:

- a pull toward sycophancy, such as validating the user's framing instead of pushing back
- a default toward verbosity
- occasional over-caution
- loose calibration between stated confidence and actual reliability

His staff's four complaints match this list item for item.